An unclosed parenthesis in a regex pattern is enough to make a tool search fail in the Claude API. The request was accepted, so the status is 200, and the failure is reported in the body:

```json
{
  "type": "tool_search_tool_result",
  "tool_use_id": "srvtoolu_01ABC123",
  "content": {
    "type": "tool_search_tool_result_error",
    "error_code": "invalid_tool_input",
    "error_message": "Invalid regular expression pattern: missing ) at position 1"
  }
}
```

Here `error_message` describes the broken pattern and `error_code` classifies it. The nested type that marks a failed run of the tool search tool is `tool_search_tool_result_error`.